**When a background task finishes and Claude Code passes the notification to the model, does it get any hint that a person didn't type it? I'm building on the TypeScript Agent SDK and wondering whether to add my own label.**

Claude Code already adds one. It prepends a notice to the task notifications it sends to the model, and that notice says the notifications are automated events.

One subkind gets different wording. For `scheduled-trigger`, Claude Code prepends another notice, which additionally frames the delivery as an assigned task. A subkind describes what raised the notification, and your app can read it from `origin.subkind` on the `SDKResultMessage` when `origin.kind` is `"task-notification"`.